After defending her thesis, Mei clears most of the journal articles out of her Claude project and keeps only a few chapters she plans to turn into papers. While the project was stuffed with articles, she had watched Claude search through them before answering. She asks herself whether she must build a fresh project to get away from that search-based mode.

She does not need to. That mode is retrieval augmented generation (RAG), which Claude turns on when project knowledge approaches or exceeds the context window limit on paid plans (Pro, Max, Ultra, Team, and Enterprise). The switch is not one-way. If the project's knowledge later falls below the context window threshold, Claude can automatically convert the project back to context-based processing. Mei only has to remove the articles she no longer wants, and Claude handles the conversion without any setting on her part.